**Getting the date a member finished a Claude Academy course**

Code that reports completion dates from the Admin API's Claude Academy enrollments meets three cases. A finished course with a known date carries that time. A finished course whose date is unknown carries `null`. An enrollment with any status other than `completed`, such as `enrolled`, `in_progress` or `withdrawn`, lacks the field entirely. The field in question sits inside the status object and is named `status.completed_at`.